Team size changes how much process is needed to share Claude Skills, which are custom instructions for specific tasks. Every team is advised to keep skill specifications in a shared document repository. For a smaller team, a template covering name, description, instructions and version info is the recommendation. A medium or large team adds governance: an owner per domain such as finance, legal or marketing, a skill library on a central wiki or shared drive, usage examples and troubleshooting per skill, versions with a changelog, and quarterly reviews that update or retire outdated skills. Anthropic set this out in its November 19, 2025 article on creating Skills.